Each time work arrives, Diego's automation boots a new virtual machine to host a self-hosted Claude Code runner. The quickest way he found to hand over the runner's startup secret was to paste it into the boot script in the VM's user data.

That shortcut doesn't fit on-demand runners behind the self-hosted Agent Proxy, the public-beta proxy that carries sessions' traffic to allowed hosts. On on-demand VMs, the secret that a runner starts with should arrive through the platform's secret delivery. It stays out of both the VM's user data and its instance metadata.

The runner reads the secret as a file, and Diego passes that file's path with `--environment-secret-file`. A path in arguments is fine, but the secret itself never belongs in a command's arguments, encoded or not. After changing his automation, he inspects a VM's user data and confirms that it contains no secret.